Two questions stand between a batch result and Claude's words in Go: did the request succeed, and is this content block text? The Anthropic Go SDK answers both by type. For the Message Batches API, the outcome is checked against `anthropic.MessageBatchSucceededResult`, and each entry of `r.Message.Content` is checked against `anthropic.TextBlock` before reading `Text`. Both checks begin with `AsAny()`.

```go
var parts []string
if r, ok := result.Result.AsAny().(anthropic.MessageBatchSucceededResult); ok {
    for _, block := range r.Message.Content {
        if tb, ok := block.AsAny().(anthropic.TextBlock); ok {
            parts = append(parts, tb.Text)
        }
    }
}
```